**Four assumptions about tool runner results that do not carry across SDKs**

The tool runner is a beta SDK helper that runs tools when Claude calls them and manages the exchange of messages. Its details vary by language, so habits from one SDK can mislead in another.

**"Every SDK includes a runner."** Rust is the exception. No tool runner exists in the Rust SDK. A Rust program executes tools and adjusts their results in the manual tool-use loop, where the application handles tool calls, results and conversation history itself.

**"Some method will give me the results before they enter the history."** Ruby has no such hook. By the time `runner.next_message` returns, the results already sit at the tail of `runner.params[:messages]`. Edits happen directly on that last entry, and they must happen before the next request is sent to Claude.

**"Pushing only my tool results is enough, because the runner records the assistant turn."** In PHP, `$runner->pushMessages()` flags the state as mutated, which switches off the automatic append for that turn. The call needs both messages, assistant first:

```php
$runner->pushMessages(
    ['role' => 'assistant', 'content' => $message->content],
    ['role' => 'user', 'content' => $toolResults],
);
```

Here `$message` is the current turn and `$toolResults` is the array of `tool_result` blocks that the application built.

**"The cache marker looks the same everywhere."** The ephemeral `cache_control` value that enables prompt caching on a result has its own form in each language:

| SDK | Form |
|---|---|
| Ruby | `block[:cache_control] = {type: "ephemeral"}` |
| PHP | `'cache_control' => ['type' => 'ephemeral']` |
| Java | `BetaCacheControlEphemeral.builder().build()` |
| Go | `anthropic.NewBetaCacheControlEphemeralParam()` |

Ruby and PHP place the value on the `tool_result` block itself. Java and Go place it on the inner text block that the tool returns.